**Four questions answered after a transaction diagram**

What happened, who was involved, what moved and what was the net result: a written account of 3–6 sentences answers these once the flow diagram is drawn. It names the core action (swap, transfer, deposit, stake and so on), describes the wallets and contracts in plain terms, states which assets went in which direction, and says what the organization's wallets ended up with or paid out. Claude is asked to write it as Step 5 of tres-tx-story, a skill in the TRES Finance plugin for Claude Code.